**Reading strangers' text and acting on it**

An events company's agent has to read venue websites and inbound emails, then update bookings. Dropping either half makes the product useless, yet outsiders write everything it reads.

Claude Managed Agents (beta) recommends one of three designs for this case:

1. **Split reading from acting.** In one multiagent session, a lead agent hands tasks to a fetcher, which reads the web, and a writer, which changes files or records. These agents share the sandbox, its files and the vault credentials, so only their tools and conversations are separated.
2. **Offer one narrow custom tool.** The application runs it, checks its input and holds the credential.
3. **Require a person's approval.** Setting `always_ask` on the powerful tool makes each call wait for someone to approve it.

A single booking update suits the second design, with the company's backend validating every request.